A chess-coaching site's developer has just saved `workspace-<session-id>.tar` during a database restore of self-hosted Claude Managed Agents. His plan is to drop it into his project folder and browse the opening drills in his IDE.

That plan skips the precautions these files need. An agent wrote everything in a session's `/workspace` directory, so the contents count as untrusted. He should first list the archive and confirm that the files he expects are there:

```bash
tar -tf "workspace-$session.tar"
```

Then he should unpack it in an empty directory, not in his project. He must not run `git` in that directory. The rule covers indirect runs too, so an editor or a shell prompt that calls `git` has to stay away from the folder. The same handling applies to archives copied from Kubernetes sandboxes and from Docker Compose volumes.